# Code review: a Python script that totals Claude API spend

A teammate's script calls the Claude API's legacy Get Cost Report endpoint, `GET /v1/organizations/cost_report`, using the `requests` library:

```python
import os
import requests

URL = "https://api.anthropic.com/v1/organizations/cost_report"
HEADERS = {
    "anthropic-version": "2026-10-21",
    "Authorization": f"Bearer {os.environ['ANTHROPIC_API_KEY']}",
}

report = requests.get(URL, headers=HEADERS,
                      params={"starting_at": "2025-08-01T00:00:00Z"}).json()
dollars = sum(float(item["amount"])
              for bucket in report["data"] for item in bucket["results"])
```

**The headers are fine.** They match the documented request, which authenticates with `Authorization: Bearer $ANTHROPIC_API_KEY` and sends `anthropic-version: 2026-10-21`.

**Bug 1: the total is 100 times too large.** The script treats `amount` as dollars, but the field is a decimal string in cents and may include fractional cents. An item with `"amount": "123.78912"` and `"currency": "USD"` cost about $1.24.

**Bug 2: only the first page is counted.** An HTTP 200 response has three top-level fields, and the script reads only `data`, the array of time buckets. It ignores the boolean `has_more` and the cursor `next_page`. When `has_more` is true, `next_page` holds an opaque value such as `"page_MjAyNS0wNS0xNFQwMDowMDowMFo="`, which goes into the next request as the `page` query parameter. With the default `limit` of 7, any longer range is cut short.

The revision fixes both problems:

```python
from decimal import Decimal

params = {"starting_at": "2025-08-01T00:00:00Z"}
cents = Decimal(0)
while True:
    report = requests.get(URL, headers=HEADERS, params=params).json()
    for bucket in report["data"]:
        for item in bucket["results"]:
            cents += Decimal(item["amount"])
    if not report["has_more"]:
        break
    params["page"] = report["next_page"]
dollars = cents / 100
```

**Follow-up.** This endpoint is part of the legacy Usage and Cost API. New integrations should use `GET /v1/organizations/analytics/cost` in the Usage and Cost Analytics API.